Mei-Ling is writing a parser for her platform's customer records on the Claude platform, and she must handle the feature list of Enterprise Frontier Safeguards, a program in which Anthropic approves an entity and may approve individual features.

In the User Profiles API, the `features` map of a `UserProfileEfsProgram` object uses these keys:

- `data_retention_exemption`: use of models that normally require data retention, without the data being retained
- `cmek`: customer-managed encryption keys
- `storage`: customer-owned storage

A key's presence does not show approval, because every feature that the caller's organization may read has a key whether or not it is approved. A missing key does not mean that the feature is inactive either. Anthropic may add features, so Mei-Ling's parser should ignore any key it does not recognize.